**Q: Where do the colors and title styling on a strip profile come from? Does Claude just pick something that looks on-brand?**

Guessing is ruled out. The fsi-strip-profile skill, part of the investment-banking plugin in Anthropic's anthropics/financial-services repository, tells Claude it must research the company's actual brand colors via web search before creating slides, adding "Do not guess or assume colors." If brand guidelines are provided, they are to be followed. Titles are left-aligned and set in title case, not ALL CAPS. Fonts are to stay consistent everywhere in the profile, including inside tables.